**`pause_turn` and the missing result block error**

`pause_turn` is a `stop_reason` value in the Claude API that marks a paused response. When it precedes the error `was found without a corresponding ... block`, and the message does not indicate a missing tool definition, the cause is an added user message. That addition keeps a waiting server tool, whose call has no result block, from running. Remove the user message so that the request ends with the paused response as an `assistant` message.